## Code review: a compatibility flag for an older Java MCP server

**Change under review** (Claude Code project file `.mcp.json`):

```json
{
  "mcpServers": {
    "inventory": {
      "type": "http",
      "url": "https://mcp.example.com/mcp",
      "bareElicitationCapability": true
    }
  }
}
```

**Author's note.** The inventory server refused Claude Code's connection with `This server (Java MCP SDK 0.17.0 or older) rejected Claude Code's elicitation capability`.

**Comment 1, diagnosis.** The cause is right. In its handshake, Claude Code declares two elicitation modes, `form` and `url`, and servers built on Java MCP SDK 0.11.0 through 0.17.0 can't parse them. A teammate might instead see the server's own text, such as `Unrecognized field "form"`; the same remedies cover that case.

**Comment 2, placement.** Approved. `bareElicitationCapability` is a per-server field, and it sits inside the `inventory` entry where it belongs. An `http` entry accepts it, as do stdio, `sse`, and `ws` entries.

**Comment 3, client version.** The field needs Claude Code v2.1.281 or later. Please mention that minimum in the pull request description so that people on older releases know to update.

**Comment 4, testing.** Restart Claude Code after the edit. `/mcp` should then list `inventory` as connected.

**Comment 5, follow-up.** The other fix is on the server: upgrade to Java MCP SDK 0.17.1 or later, or to Spring AI 1.0.7+ or 1.1.6+. Please open a ticket for that upgrade and include deleting this field once the new server version is deployed.